Claude Sonnet 4.6 came out on February 17, 2026 with support for extended thinking and a 1M token context window, the latter in beta at the time. Anthropic described it as its latest balanced model, combining speed and intelligence for everyday tasks. The launch also highlighted improved agentic search performance achieved while consuming fewer tokens.